Hamid's catering server crashes when someone skips the "notes" box or leaves "vegetarian option" unticked. His code assumes every field comes back filled.

The questions are a form request in Model Context Protocol (MCP) elicitation, which lets a remote server ask the person using Claude for input during a tool call. On specification version 2026-07-28, answers from a chat conversation vary in three ways:

- Claude can leave an empty optional field out of `content`.
- A text field can come back as an empty string if the person clears its default.
- An unticked checkbox can come back `false`.

Hamid should handle missing keys and empty strings, and treat both `false` and a missing boolean as no. Making the checkbox mandatory isn't the fix. A boolean field doesn't belong in `required`, because Claude doesn't treat it the same way everywhere.